**Declaring the dependency in Maven**

A teammate sent Hector a single line of Gradle syntax for adding Claude to a Java project, but the museum ticketing application he contracts on is built with Maven. Pasting the line into his XML build file produced only a parse error.

The same library, the Anthropic SDK for Java, installs with Maven through a `<dependency>` element. It gives Java applications access to the Claude API and is published on Maven Central. Hector adds this block:

```xml
<dependency>
  <groupId>com.anthropic</groupId>
  <artifactId>anthropic-java</artifactId>
  <version>3.27.0</version>
</dependency>
```

The values match those in the Gradle line `implementation("com.anthropic:anthropic-java:3.27.0")`. Only the layout differs: `groupId` holds `com.anthropic`, `artifactId` holds `anthropic-java`, and `version` holds 3.27.0. The ticketing application has to run on Java 8 or later.